Marcus maintains a customer support bot that runs on an API key scoped to his team's workspace in Claude Console. His manager asks for a list of everyone in the organization, so he reuses that key in a new script. The key can't do the job.

Listing organization members is an Admin API task, and keys scoped to a single workspace can't call the Admin API (the endpoints under `/v1/organizations`). It accepts three credentials:

- an OAuth token with the `org:admin` scope
- an Admin API key
- a personal or service account key that isn't scoped to one workspace

Only organization admins can create the first two. If Marcus isn't an admin, he can't generate an `org:admin` token or an Admin API key himself and needs an admin's involvement for either. His bot's workspace key stays unsuitable for this work.